Two hundred free data credits come at the start for users of the Rampify plugin in Claude, and paid plans include a monthly allowance of credits. The credits are spent on data that Rampify buys, such as keyword volumes. Before any use in Claude, a person needs a Rampify account, which is free to start, and must have added a site to it.